**New to this. Rolling out Claude Cowork on Enterprise: SSO, roles, connectors. Which goes first?**

Set up single sign-on (SSO) first, then role-based access controls (RBAC), then connectors, which link Claude Cowork to tools such as Slack, Google Workspace and M365. Connectors come after RBAC so that access controls are already set by the time connectors go live. Setting things up is separate from switching them on for everyone, though. Hold off on two actions until both SSO and RBAC are fully configured: enforcing SSO, and migrating users to custom roles. Doing either early can cut people off from signing in or from features.